# Naming and Tagging Conventions in Claude Quickstarts

Claude Quickstarts, kept in the anthropics/claude-quickstarts GitHub repository, is a collection of starter projects for building applications with the Claude API. Its development guide, the file CLAUDE.md, opens with conventions that bind every quickstart.

The first concerns the variable that holds an Anthropic SDK client instance, which is always called `client`:

```typescript
const client = new Anthropic();
```

```python
client = Anthropic()
```

Source files follow this rule, and so do the code snippets printed in READMEs and guides.

A second convention governs how contributors refer to Claude Managed Agents. The acronym "CMA" is never used. Prose and comments say "Managed Agents" or "Claude Managed Agents", while identifiers, file names and log prefixes spell the name out. A file is therefore `managed-agents.ts` and not `cma.ts`, and a log line begins with `[managed-agent]` and not `[cma]`.

The third convention is an attribution tag. Each Managed Agent that a quickstart creates carries `metadata.anthropic_cookbook` with the value `claude-quickstarts/<quickstart-directory>`, for example `claude-quickstarts/chat-sdk`. The tag can be set in `agent.yaml`, in `ant apply` frontmatter, or in the `agents.create` call. The guide gives the maintainers' reason in one sentence: "This is how we see which quickstarts people run."

Spelling the tag correctly matters because mistakes are silent. CLAUDE.md says to use only lowercase letters, digits and hyphens, since a value in any other shape is ignored for attribution and no error appears. Session metadata needs no tag of its own, because sessions inherit it from their agent.